Suppose a database URL for self-hosted Claude Managed Agents names one port beside the host and a different port after the `?`. Following an upgrade from any release, that mismatch prevents the server from starting, and so does a mismatch in user, password, host, or database. The fix is to remove the value in the main body of the URL and retain the later one. That later portion, everything after the `?`, is called the query, and its value is the one to keep.